The Claude Platform on AWS model list for async tools in Claude Managed Agents (beta) is contained in the list shared by the Claude API and Claude Models on Google Cloud (Anthropic managed). An app that lets its agent work during tool calls can therefore keep one model on all three platforms by choosing a listed Fable, Opus, Sonnet, or Haiku model, for example Claude Fable 5.1. A Mythos model doesn't carry over to Claude Platform on AWS.